Missing the start of an agent's activity is the risk when a Java program prompts a Claude Managed Agents session and only then begins streaming, since anything that happens in the gap never comes through that stream. Reversing the order closes the gap. In the Anthropic Java SDK (beta namespace), the user message may be built early, but its `send` call has to follow `streamStreaming(session.id())`.

```java
var message = BetaManagedAgentsUserMessageEventParams.builder()
    .addTextContent("Review the auth module")
    .build();

try (var stream = client.beta().sessions().events().streamStreaming(session.id())) {
    client.beta().sessions().events().send(session.id(),
        EventSendParams.builder().addEvent(message).build());
}
```